A long conversation with Claude may call for a different effort setting in its later turns than in its early ones. Through InvokeModel on Amazon Bedrock's `bedrock-runtime` endpoint, the request can include a message with `role: "system"` that carries `output_config.effort`. For this to work, choose a model with support for the feature on `bedrock-runtime` and also send the beta `mid-conversation-output-config-2026-07-01`. This beta capability is called per-message effort.